**Uninstalling the Claude Code VS Code extension wipes my old chats and settings, right?**

No, both stay on your computer. Sessions remain in `~/.claude/projects` and settings remain in `~/.claude/settings.json`. The Claude Code CLI reads those same two locations, so keep that in mind before deleting anything. To clear out one project's sessions along with its related local data, run `claude purge`, a command that needs the standalone CLI installed. For settings, open `~/.claude/settings.json` and delete the key of each setting you no longer want.